**Hidden spend and a lost batch after one 429**

An eval against the Claude API hits a single 429, and soon the whole batch of cases is torn down while spending has grown without anyone seeing it. Retry code that fires again instantly after each failure can cause both outcomes. Skipping retries altogether has its own cost, since transient errors then look like failures, but instant resending does more damage. The pattern to look for in the harness is a zero-delay retry loop, and the remedy is jittered backoff with limited attempts.